A platform administrator's company starts developer tools through an in-house launcher program. Developers begin Claude Code through it, but she needs the processes Claude Code starts in the background to go through it too.

On macOS and Linux, the `processWrapper` setting puts a corporate launcher command in front of those background processes. It needs Claude Code v2.1.210 or later and belongs in user or managed settings only. The value is a string used as an argv prefix, such as an absolute path with optional arguments:

```json
{
  "processWrapper": "/opt/corp/launcher --profile claude"
}
```

When Claude Code runs the launcher, it appends its own command line. The launcher has to `exec` into Claude Code and follow the launcher contract. With the key unset, the default, background processes start unwrapped.